Ana inherited the configuration for a university's third-party (3P) deployment of Claude Desktop. She keeps a spreadsheet in which she guesses which of the old keys might stop working, and she has no dates to put beside them.

The Setup window in Claude Desktop can supply those dates. Version v1.52386.0 (2026-09-10) added a deprecation notice there for 3P deployments. The notice appears under any managed-configuration setting that is scheduled to stop being accepted, and it names both the date and what to use instead. On a device with v1.52386.0 or later, Ana opens the Setup window, looks through the settings for notices, and copies each date and replacement into her plan. She can then change each affected setting before its date arrives.